**Q: We haven't hooked up our mail or ERP to anything. A colleague told me the RFQ-reading skill in Claude for Manufacturing works anyway if I just paste the email and upload the PDF. Is that true?**

Your colleague is correct. The `customer-inquiry-intake` skill runs on a pasted email and an uploaded PDF with no connector at all. It can read Microsoft 365 mail, attachments and document libraries, but when Microsoft 365 is not available it tells Claude to accept the request for quote (RFQ) pasted or uploaded, and extraction is unchanged.

The missing ERP connection affects a different part of the work. Without closed-work-order cost from the ERP, the bid/no-bid recommendation is scored on capability and dates alone and says so.